**"Not found" responses for service accounts and federation resources in Terraform**

A "not found" answer for service accounts, workspace service accounts or federation resources can be a sign of missing access when you use the Anthropic Terraform provider on the Claude API. The API returns it when the provider's federation profile or login lacks the `org:admin` scope. It returns the same answer when a login holds `org:admin` but belongs to a person who is no longer an organization admin. An API key is treated differently and gets a clear refusal.